# Security Briefing: How the Voltn Connector Handles Access

**Subject.** The connector for Voltn, a European file sharing and collaboration platform, is listed in the Claude marketplace. Its purpose is to let people search, read, organize and share the documents in their Voltn space by talking to Claude in natural language. The listing describes this access as secure and groups four claims under the heading "Security by design". Each point below is the listing's own claim.

**Identity.** Every user signs in with their own Voltn account, and the sign-in goes through OAuth, the authorization method the connector uses. Each action then runs with the permissions that the user already holds in Voltn.

**Credentials.** The Voltn access token, the credential for access to Voltn, remains on the server. The AI is never exposed to it.

**Records.** Voltn's audit trail, its log of actions, captures everything done through the connector. The record includes the connector's identity and the IP address from which the action originated.

**Deletion.** The connector never deletes a file or a folder. It can still change how content is arranged: Claude can create folders, upload notes it has written, and rename, move or copy files. A review of the connector should therefore treat it as able to add and rearrange content, within the signed-in user's existing permissions, while removal of files and folders lies outside what it does.